A scheduling tool for a sports league asks Claude to fit hundreds of games around venue conflicts. On the hardest seasons, Claude's thinking consumes the entire `max_tokens` limit, and the Claude API response ends with a `stop_reason` of `max_tokens` before any schedule appears. The developer's workaround resends the original prompt from scratch and hopes for a shorter run.

Resumable Messages fits this case. When thinking uses all of `max_tokens`, it lets Claude continue the same reasoning in another request, so the scheduling tool can follow up on the work already done.

The limit covers thinking and text together, which is why reasoning alone can exhaust it. The other available fixes are raising `max_tokens` when the request needs the reasoning and lowering effort when it doesn't.